**Troubleshooting Claude Tag answers from a connected CRM**

These entries cover problems that can come up when a team asks Claude Tag (@Claude) about deals and accounts in a channel with a CRM connection.

**A customer or record you expect is missing.**
Claude Tag sees only the CRM data visible to the login your admin connected, so a record outside that login's view is out of its reach. Start by sending this in the channel:

```
@Claude what can you access from this channel?
```

Then ask your admin to check the CRM connection to that channel.

**The answer leaves out yesterday's call.**
The call may not have been logged in the CRM yet. Look at the last activity in the record, and make that check before you pass any deal or account answer on to someone else.

**A detail is wrong, such as a person's role.**
Correct it in the thread, and Claude Tag revises its answer. If the error could recur, also ask Claude to remember the correction for the channel, which uses the channel memory feature.

**You are unsure how to refer to a stage or field.**
Claude Tag matches the stage and field names your CRM uses, so write those names in the request. When the CRM's name for stage 3 is "Proposal", write "Proposal".